`TASKS.md` has a fixed location under the task-management skill of Anthropic's productivity plugin. The skill's rule for Claude is printed in bold: "Always use `TASKS.md` in the current working directory." Two cases follow from it. If the file already exists there, Claude is to read from it and write to it. If it does not exist, Claude is to create it, using the template that the skill supplies.